For Claude Models on Google Cloud (Anthropic managed), the ready-made self-hosted workers of Claude Managed Agents (beta) are not the ones to use. Skip both the `ant` CLI worker and the SDK workers for Python, TypeScript and Go, and implement a worker of your own. A custom worker calls the Environments Work endpoints directly and does the jobs the SDK workers would otherwise do.